**Q: My week is split between fiddling with how our buttons look and writing regex I can never get right. Does the Playground plugin from the Claude marketplace have anything for either job?**

It has a built-in template for each. The Playground plugin generates playgrounds, which are interactive single-file HTML explorers with visual controls and a live preview. For the button work, pick the Design Playground template, which is meant for exploring visual components such as buttons, cards and typography. For the regex work, pick the Data Explorer template, which is meant for constructing SQL queries, API calls and regex patterns. These are two of the plugin's six templates. The listing's sample prompts include "create a playground for button design styles" and "build a SQL query explorer for my users table".